**Medium effort default and "ultrathink" in Claude Code 2.1.68**

Medium effort became the default for Opus 4.6 in Claude Code 2.1.68, released March 4, 2026, for subscribers on the Max and Team plans. The release described this effort level as the sweet spot between speed and thoroughness, working well for most tasks. Subscribers could change it at any time with the `/model` command. Version 2.1.68 also re-introduced the "ultrathink" keyword, which enabled high effort for the next turn.

```
/model
```